**Does Anthropic's 45% tool search saving prove the model finds the right tool cheaply in a big catalog?**

No, that measurement didn't exercise tool discovery. It ran a 20-issue triage job on Claude Sonnet 5 with prompt caching on and up to 502 tools, with the added catalog tools either loaded or marked `defer_loading` behind tool search. The agent's own two tools were always loaded, and every tool call went to one of them. No run called a catalog tool or the tool search tool.

The 45% figure, $0.56 against $1.02 per run at 502 tools, therefore shows only what carrying unused definitions costs. If your agent must search for and call deferred tools, measure cost and accuracy on your own tasks.